**Q: My build is broken, and separately a pod is failing on our Kubernetes dashboard. What's the best way to show each of these to Claude Code?**

For the build, paste the error output into the Claude Code prompt first, then send:

```text
here is a build error. fix the root cause and verify the build succeeds
```

For the console problem, use a screenshot. You can paste it, drag it in, or @-mention it (type `@` to reference the file). Then ask for both the cause and the exact commands:

```text
here is a screenshot of our Kubernetes dashboard. walk me through why this pod is failing and give me the exact commands to fix it
```

In both cases Claude Code works from the real artifact instead of your description.